The 4D Framework, also known as the AI Fluency Framework or simply the 4Ds, is a set of four competencies for working with AI: Delegation, Description, Discernment and Diligence. Claude Academy teaches it in the course AI Fluency for K-12 Educators, which applies each competency to the daily work of pk–12 educators. The course maps the framework onto tasks that teachers already do, ranging from lesson planning to parent communication.